Finding collaborating investigators, learning which sites are most active in a disease area and checking a track record are tasks for principal investigators and site coordinators. Screening an institution's patient population for eligibility and locating recruiting studies for referrals fall to research coordinators, recruiters and research navigators, who might ask Claude, "Find recruiting Phase 3 diabetes trials with HbA1c eligibility criteria between 7-10% for our Boston research site". Both groups can do this work with Claude's ClinicalTrials.gov connector.